Whether Claude can still message a subagent by name once Claude Code is restarted and the session resumed depends on the main conversation's last compaction. Names Claude assigned from the main conversation after that point carry over, while older ones are lost. Versions earlier than v2.1.299 dropped every name and refused name-based sends, even with a working agent ID. For a subagent launched as a teammate in an agent team, the agent team limitations apply instead.